Rosa runs operations for a small logistics company. During a warehouse software migration, her team switched off the Claude API key that the routing service used, and now that the migration is finished she wants that same key working again from her deployment script.

The Claude API has a call for this in its beta organization API: Enable API Key, which turns a disabled API key back on. It is a POST request with the key's ID in the path:

```
POST /v1/organizations/api_keys/{api_key_id}/enable
```

Rosa should check what state the key is in first. The endpoint works on disabled keys, and it cannot revive a key that has been archived or has expired. A disabled Admin API key is also an exception, since it can be turned back on only in the Console.